"How long can one reply be?" asks a developer whose tool generates employee training manuals and lets admins pick a model from a dropdown. She wants to validate the requested length before calling the Claude API.

The number to check is each model's maximum output, which `max_tokens` draws on for thinking and text together. There are two tiers:

- **128K tokens:** Claude Fable 5.2, 5.1 and 5; Claude Mythos 5.2, 5.1, 5 and Mythos Preview; Claude Opus 5.6, 5.5, 5, 4.8, 4.7 and 4.6; Claude Sonnet 5.6, 5.5, 5 and 4.6; and Claude Haiku 5.5.
- **64K tokens:** Claude Opus 4.5 and Claude Haiku 4.5.

Her dropdown therefore needs the lower bound only for those two 4.5 models. Switching a manual from Claude Haiku 4.5 to Claude Haiku 5.5 doubles the available output.